**Claude Code features missing under Claude for Government**

Agency users running the Claude Code command-line tool through Claude for Government, an early access setup, will find that some features cannot be used. The deciding rule is the account type: anything in Claude Code that depends on a claude.ai account is out of reach for the tool in this configuration. Remote Control, cloud scheduled tasks, and cloud sessions are among the features that fall under this rule. Fast mode is also unavailable in this setup.